Claude Sonnet 5.6 and Claude Opus 5.6 have the lowest entry in the Claude API's tool use pricing table. With at least one tool provided and `tool_choice` set to `auto` or `none`, the system prompt that the API adds automatically to enable tools takes 285 tokens on both. Claude Sonnet 5.5 and Claude Opus 5.5 follow at 286 tokens under the same settings. For all four of these models, the table lists no token count for a `tool_choice` of `any` or `tool`.